A cloud architect's team runs Claude Code on Amazon Bedrock, and her finance partner keeps asking how much the developers use it. She has been piecing together a monitoring plan from general observability blog posts. A guide written for her platform already exists: "Claude Code Monitoring Implementation (Amazon Bedrock)", which gives detailed guidance on monitoring Claude Code usage on Amazon Bedrock.

The guide is the file `assets/docs/MONITORING.md` in the GitHub repository `aws-solutions-library-samples/guidance-for-claude-code-with-amazon-bedrock`, at this address:

https://github.com/aws-solutions-library-samples/guidance-for-claude-code-with-amazon-bedrock/blob/main/assets/docs/MONITORING.md

For background, Claude Code tracks usage, costs and tool activity by exporting telemetry through OpenTelemetry (OTel), with metrics as time series data and events over the logs/events protocol. That export is opt-in and starts with `CLAUDE_CODE_ENABLE_TELEMETRY=1`. The Bedrock-specific guidance is in the guide.